**I grouped connector usage by product and got a single `office_agent` row for the connector. I expected separate product values for Excel and Word. How do I tell them apart?**

Excel and Word are not `product` values on Get Connector Usage (`GET /v1/organizations/analytics/connectors`). For a row whose `product` is `office_agent`, the per-surface breakdown sits in that row's `office_metrics` object, which has entries for `excel`, `outlook`, `powerpoint` and `word`:

```json
"office_metrics": {
  "excel": { "distinct_session_connector_used_count": 0 },
  "outlook": { "distinct_session_connector_used_count": 0 },
  "powerpoint": { "distinct_session_connector_used_count": 0 },
  "word": { "distinct_session_connector_used_count": 0 }
}
```

Each count is the number of distinct Office Agent sessions in which the connector was used. It is approximate in date-range mode (typical error under 2%) and null on aggregated rows where a distinct count cannot be computed. Access requires a Claude Enterprise plan and a key with the `read:analytics` scope.